**The seven-day vote in SEP-3398**

SEP-3398, the Model Context Protocol (MCP) Release Cycle Updates proposal accepted on 2026-10-14, uses a seven-day Core Maintainer vote. The period allows participation across time zones and gives those absent from a meeting a defined opportunity to vote. Approval takes a majority of the eligible group, which avoids acceptance based on a small meeting turnout; the cost is that enough participation is needed before each deadline. For emergency changes during hard freeze, the primary release manager may shorten the seven days when needed.